**Q: Scheduled tasks run with nobody at the keyboard, so I figure their Cowork cloud sessions count as agent-owned in the Claude Compliance API. Correct?**

No. Each cloud run of a Cowork scheduled task takes place in a session with the same owner as the task. If a user created the task in Cowork, the sessions are user-owned: `user` identifies that person, while `agent_id` and `started_by_user` are both `null`. In the list from `GET /v1/compliance/apps/sessions/remote`, they carry the `product_surface` value `cowork_remote`.

Because the `user_ids[]` filter matches on the owning user, naming the task's creator in that filter returns these sessions. The remote session endpoints are restricted to Claude Enterprise organizations, and coverage of some products is in beta.